Code w/ Claude 2026 Tokyo listed several workshops led by Anthropic staff. They included "How we Claude Code" with Jason Schwartz (10:00–10:45), "Ship your first Managed Agent" with Koki Yoshida (11:00–11:45), "Agents that remember" with Sam Jiang (12:00–12:45) and "Agent Battle: Mine the most diamonds in 45 minutes" with Liam Plambeck (15:00–15:45). All of these times are in Japan Standard Time (JST).